**User namespaces are definitely allowed on our Linux host, so bubblewrap should start for everyone using Claude Desktop Code sessions. Why does it still fail for some accounts?**

Allowing user namespaces doesn't rule out SELinux. A login mapped to a confined SELinux user, for example `user_u` or `staff_u`, can be prevented from starting `bubblewrap` even with namespaces available. That is one possible reason the check passes for some accounts and fails for others, and it's why you test one login of each SELinux mapping.

If SELinux is the cause, don't install `socat`. With both packages present, every sandboxed shell command would fail for those users. Without `socat`, shell commands run unsandboxed unless a setting requires the sandbox.